**Reusing chunk context for a second search method**

Once a RAG (Retrieval Augmented Generation) pipeline has generated context for each chunk in order to embed it, that context has a second use. It can also be combined with BM25 search, producing a hybrid search that raises retrieval performance beyond what the context-enriched embeddings (Contextual Embeddings) deliver alone. In Anthropic's Contextual Retrieval approach, shown in the Claude Cookbook, this reuse of chunk-specific context with BM25 goes by the name Contextual BM25.